Prompt injection means instructions embedded in content that an agent reads, such as webpages or API responses, which change what the agent does next. In Claude Managed Agents (beta), it is one of the risks of giving a cloud environment `unrestricted` networking. A second risk sits alongside it: in that mode nothing in the sandbox is guaranteed to stay there. Files, tool outputs and any credentials or secrets a developer placed in the sandbox can all be sent out.